**`sep-NNNN.yaml`: the MCP conformance traceability file**

`sep-NNNN.yaml` is the traceability file that the Model Context Protocol (MCP) conformance repository holds for a Specification Enhancement Proposal (SEP). It maps every MUST, MUST NOT, SHOULD and SHOULD NOT in the SEP's Specification section either to a check ID or to a documented exclusion. An exclusion that is a framework gap also needs a tracking issue. SEP-2484 defines the format of the file and the dispute process. A Standards Track SEP that introduces or modifies observable protocol behavior needs this file before it can reach `final`.